**`url_sources.user_input`**

`user_input`, part of `url_sources` in the web_fetch tool config for Claude Managed Agents, controls whether URLs written in the text of user messages may be fetched. It has two settings: "all", the default, and "none". Each can be written as a plain string or as an object, so "none" and `{"type": "none"}` mean the same thing. Unlike the tool-result filters beside it, this field has no `only` or `except` list. It is set on the beta Create Agent endpoint (`anthropic-beta: managed-agents-2026-04-01`).

```json
{
  "name": "web_fetch",
  "url_sources": {"user_input": {"type": "none"}}
}
```